"I asked for five minutes of patience and four parallel calls, and I got neither," says a developer of a sailing-route planner. His agent runs on Claude Managed Agents (beta) in a `self_hosted` environment, started with the `ant` CLI like this:

```bash
ant beta:worker poll --on-work ./launch.sh \
  --max-idle 300s --max-concurrent-calls 4
```

`--max-idle` sets how long a worker waits on an idle session, and `--max-concurrent-calls` sets how many of a session's tool calls can run at once. The catch is `--on-work`, which makes the poller call a script for each work item instead of running tools in process. With that option present, `ant beta:worker poll` ignores both flags.

He removes them from the poller and adds them to the command that `launch.sh` starts:

```bash
ant beta:worker run --max-idle 300s --max-concurrent-calls 4
```